While Claude is thinking, the spreadsheet-analysis app that Oskar built in PHP shows only a spinner. He tried estimating progress by counting characters and wanted a number from the API instead.

The `thinking-token-count` beta fits. It gives estimated tokens in thinking block deltas, the incremental pieces of Claude's thinking that arrive when streaming. The Anthropic PHP SDK added support for it in version 0.24.0 (2026-05-21). Three limits apply: it was added as a beta, it concerns streaming, and the figures are estimates.

For detail on output tokens in usage data, Oskar should go one release further. Version 0.25.0 (2026-05-28) added `usage.output_tokens_details`, and it also added mid-conversation system blocks. Installing 0.25.0 or later gives him the streaming estimate and the usage field together.